**The annual report that would not load**

Late in a long session with an investor research tool, after several uploaded filings and chart screenshots, a user asks Claude to open one more annual report from a link. The same link worked in a fresh chat that morning, but now it fails.

The cause is visible in the result of the Claude API's web fetch tool. When a fetched PDF would push the request past the PDF page or size limits, the `web_fetch_tool_result` block holds an error:

```json
{
  "type": "web_fetch_tool_result",
  "tool_use_id": "srvtoolu_a93jad",
  "content": {
    "type": "web_fetch_tool_result_error",
    "error_code": "content_too_large"
  }
}
```

The new report is not measured alone. Any PDFs and images the conversation already contains use up the same limits. The developer can watch for `content_too_large`, remove filings and screenshots that are no longer needed, and try again, which can let the fetch succeed.